At a tutoring company, a backend engineer is building a service that listens for events sent from Zoom. She wants the service to check incoming requests, and she needs to know which secret that check relies on and where Zoom shows it.

For a Rivet-based integration, the key is `RIVET_WEBHOOK_SECRET_TOKEN`. The Rivet SDK reference in the partner-built Zoom plugin for Claude describes it as the secret used to verify webhook requests. It is required for receiver flows, and her service is one because it receives those requests. It is a separate value from the client secret held in `RIVET_CLIENT_SECRET`.

In the Zoom App Marketplace, the value is labeled Secret Token and appears on the Feature / Event Subscriptions / Access page. She copies it from there into the project's `.env` file:

```env
RIVET_WEBHOOK_SECRET_TOKEN="..."
```